A parking-garage operator has a C# kiosk app and a Go backend, and both talk to Claude. A developer types lowercase `client.beta` from a TypeScript example into each project to reach an experimental feature, and it doesn't match what either SDK offers.

The Claude C# and Go SDKs capitalize these names. The namespace for calling the API with beta features enabled is `client.Beta` in both, and beta names go in `Betas`. Only the list syntax differs.

C#:

```csharp
Betas = ["feature1", "feature2"]
```

Go:

```go
Betas: []anthropic.AnthropicBeta{"feature1", "feature2"}
```

Go's list is a slice of `anthropic.AnthropicBeta`. In both snippets, `feature1` and `feature2` stand for the exact names in each feature's documentation. The SDK then sends the `anthropic-beta` header, so neither project sets it by hand. Beta features are experimental and may be deprecated or removed.